Every Friday, Tomasz regenerates a summary of open warehouse issues and wants it to replace last week's text in a stored note. The summary grows a little each month, and he wonders how large it may get.

On Amazon Bedrock, the beta Update a Memory endpoint (`POST /anthropic/v1/memory_stores/{memory_store_id}/memories/{memory_id}`) handles this through its `content` body parameter. A memory is a text document in a memory store, and `content` sets its new text. The parameter is optional and typed as a string or null. The text is UTF-8, with a maximum of 100 kB (102,400 bytes), so Tomasz should count bytes, not characters, before sending:

```json
{"content": "Open issues: dock 3 scanner, cold room sensor."}
```

On a week when he only wants to rename the note, he leaves `content` out of the body, and the existing text stays unchanged.